**`prefix_mismatch_behavior`: the `"error"` and `"drop_block"` values**

`prefix_mismatch_behavior`, set under `thinking.block_binding` in a Claude API request, controls the handling of thinking blocks that fail the prefix check. That check passes a block only while the system prompt, tool list and earlier messages are unchanged. The value `"error"` makes the API reject the request with a 400 error, and `"drop_block"` makes it drop the invalid blocks. The setting requires the beta header `thinking-binding-controls-2026-08-01`. This fragment omits all other request fields:

```json
{"thinking": {"block_binding": {"prefix_mismatch_behavior": "error"}}}
```